**Worked example: mapping a Zoom chat helper to classic OAuth scopes**

Suppose a developer is planning a Zoom app that sets up project channels for the current user. OAuth scopes are the permissions that the app requests, and the Zoom plugin in Anthropic's knowledge-work-plugins repository has a reference matching each classic scope to its associated APIs. The developer checks each feature against it.

1. **Create a channel and invite teammates.** `chat_channel:write` ("View and manage current user's team chat channels") fits. It covers creating, updating, deleting, batch deleting, joining and leaving channels, as well as inviting and removing members, including batch removal. It also covers promoting members to administrators, batch demoting administrators, and creating, updating and deleting channel mention groups and adding or removing their members.

2. **Show who administers a channel.** List channel administrators is not in the `chat_channel:write` list, so the developer adds `chat_channel:read` ("View current user's team chat channels"). That scope also lists Get a channel, List channel members, List channel mention groups, List the members of a mention group, List user's channels, and Search user's or account's channels.

3. **Pick invitees from contacts.** `chat_contact:read` ("View current user's team chat contact information") provides List user's contacts and Get user's contact details.

4. **Invite a new contact.** Send new contact invitation is the only API of `chat_contact:write`, and also the only API of `chat_contact:write:admin`.

5. **Star the new channel.** `chat_event:write` ("Manage your chat event info") exists for the single API Star or unstar a channel or contact user.

The resulting list is:

```
chat_channel:write
chat_channel:read
chat_contact:read
chat_contact:write
chat_event:write
```